A construction-management product condenses daily site logs with the Claude API. Its test cases all carry one criterion, "write a good summary", and the weekly review keeps turning into an argument about whether particular outputs deserved to fail.

An eval case needs unambiguous success criteria, and there is a simple test for that: would two independent domain experts, shown the same output, agree on pass versus fail? Here the experts would be two site managers judging separately. "Good" admits reasonable disagreement, so one may value brevity while the other wants every delivery listed. Scores under such a criterion reflect grader opinion as much as model capability.

The team rewrites each criterion until it survives the two-expert test, for example by requiring that the summary mention the crane delay and the failed concrete pour recorded in that day's log.